Claude Opus 5.5 has a context window of 1M tokens. Its max output is 128K tokens, a limit that applies to the synchronous Messages API of Claude Platform. On the input side, Claude Opus 5.5 accepts both text and images, and what it returns is text. The Claude API model ID for this legacy model is `claude-opus-5-5`.